The prefix on a Claude Haiku 5.5 model ID narrows down which AWS offering the code is written for. An ID of `global.anthropic.claude-haiku-5-5` points to Amazon Bedrock (bedrock-runtime), while `anthropic.claude-haiku-5-5` points to Amazon Bedrock. Among the AWS options, the unprefixed `claude-haiku-5-5` belongs to Claude Platform on AWS. Those three make up the full set of ways to use Claude Haiku 5.5 on AWS.